Four problems confront a startup heading from thousands of users toward millions: handing off the operational layer, growing technical operations, growing organizational functions, and creating a go-to-market (GTM) function that reaches new and broader audiences. They span the founder's own habits, the support and documentation around the codebase, back-office work like payroll, and marketing and sales. Anthropic groups them as the Scale-stage challenges in its Founder's Playbook for AI-native startups.